**Shared building blocks in the Canopy API contract**

Canopy is a JIRA-like project management application specified in `prompts/canopy/BUILD_PLAN.md`, a build plan in Anthropic's riv2025-long-horizon-coding-agent-demo repository. The repository was built for the AWS re:Invent 2025 demo and is now archived and unmaintained. The plan hands a coding agent exact Zod schemas (Zod is the library that defines Canopy's request and response types) and requires the agent to write them in `shared/src/schemas/` as its first coding step, Phase 1. Seven schema files are defined: `common.ts`, `project.ts`, `issue.ts`, `sprint.ts`, `board.ts`, `comment.ts` and `search.ts`.

The file `common.ts` holds the vocabulary that the other files can draw on. It opens with five enums, each a fixed list of allowed strings:

```typescript
export const IssueType = z.enum(['Epic', 'Story', 'Bug', 'Task', 'Sub-task']);
export const Priority = z.enum(['Highest', 'High', 'Medium', 'Low', 'Lowest']);
export const SprintStatus = z.enum(['future', 'active', 'completed']);
export const StatusCategory = z.enum(['todo', 'in_progress', 'done']);
export const UserRole = z.enum(['admin', 'member', 'viewer']);
```

Two response shapes live in the same file. `PaginatedResponseSchema` is a generic function rather than a fixed schema. It accepts any item schema and returns an object schema in which `items` is an array of that item, next to `total`, `page`, `limit` and `hasMore`:

```typescript
export const PaginatedResponseSchema = <T extends z.ZodTypeAny>(itemSchema: T) =>
  z.object({
    items: z.array(itemSchema),
    total: z.number(),
    page: z.number(),
    limit: z.number(),
    hasMore: z.boolean(),
  });
```

Failures have their own envelope. `ErrorResponseSchema` places everything under a single `error` object, which carries a string `code`, a string `message` and an optional `details` field typed as `z.record(z.unknown())`.